At a game studio, agents triage bug reports on a self-hosted Managed Agents server. A new build engineer goes looking for the console page that flags risky sessions and cannot find it anywhere.

That page belongs to risk detection, and two causes are simple to check. The first is the release: the server may need an upgrade to a release that includes risk detection.

The second is a setting. If `risk_detection.serve` is `false`, remove it from the settings file and apply the change. Because the studio runs on Docker Compose, the engineer also opens `.env` and searches for this variable:

```
CMA_RISK_DETECTION__SERVE
```

When `.env` sets it, the fix is to delete that line and follow the Docker Compose restart step. Checking both the settings file and `.env` covers the two places described for this setting on a Compose deployment.